Access bundles in Claude Tag (Claude working in a team's Slack channels) are named sets of connections, repository grants, domains, plugins and instructions. Managing them is Owner-only unless the organization is on an Enterprise plan. On Enterprise, a Claude Tag admin, meaning a member whose custom role has the `Claude Tag Admin` permission, can manage access bundles, and a channel manager can create one for their assigned channel.